A system administrator at a food-packaging plant hears that an existing connector may cover their software and wants to know which part of the job lands on her desk. The `custom-connector` skill in Anthropic's Claude for Manufacturing plugin divides the work by tier. If the vendor offers its own MCP server (Tier 1), the skill produces a research finding, a plan-tier check, step-by-step setup instructions, a scope recommendation and a test call once connected. The customer's admin generates the credentials and enables the connector. If only a community MCP exists (Tier 2), the skill produces an evaluation covering currency, maintainer, requested scope and a security review, along with a recommendation and setup instructions. The customer or an engineer installs it. In both cases the privileged step stays with a person, because a skill produces artifacts and does not host infrastructure.